**Decision guide: how to tell Claude in Chrome what you want**

Claude in Chrome is the Google Chrome extension, offered on Pro, Max, Ultra, Team, and Enterprise plans, that lets Claude work on web pages with you. Several of its features reduce how much you have to type, and the right one depends on your situation.

**You don't know what to ask.** Look at the contextual suggestions. These are prompt suggestions and helpful tips based on the website you're visiting, and they give you a starting point.

**You are on a popular platform.** Keep the command short. Claude has built-in knowledge of how to navigate platforms including Slack, Google Calendar, Gmail, Google Docs, and GitHub. A request like "schedule a meeting" or "update the doc" works without detailed step-by-step instructions.

**The target is hard to put into words.** Show it instead. You can upload an image or capture a screenshot of a specific screen region, pointing Claude at the exact button, field, or detail. For a complex layout, this is much faster than writing a description.

**You already wrote a prompt that worked well.** Save it as a shortcut, which is a stored prompt for reuse. Typing "/" in the chat brings up your saved shortcuts, and selecting one applies the same instructions instantly. Use the extension settings to edit or delete a shortcut.

**The same request comes up on a regular cycle.** Shortcuts can also be scheduled, which automates a recurring task.